**Get Service Account Workspace Member, Claude API: what inputs?**

Two path parameters, both strings, plus one optional header. `workspace_id` is the ID of the workspace you are asking about, and `service_account_id` is the ID of the service account whose membership you want. They slot into the URL in that order:

```
GET /v1/organizations/workspaces/{workspace_id}/service_accounts/{service_account_id}
```

The optional header is `anthropic-version`, also a string, for example `anthropic-version: 2026-10-21`. Separately from these inputs, the call has to be authenticated with an OAuth access token that has the `org:admin` scope; an Admin API key is not accepted here.